In the codebase of a board game rules assistant, a helper function builds each request's parameters and hands them to a shared wrapper that calls the Claude API. The wrapper accepts nothing except those parameters. One developer needs an extra, undocumented field in the request body and would rather leave the wrapper's signature alone.

The Anthropic Go SDK gives two routes for adding an undocumented field to a JSON body. The first is `option.WithJSONSet()`, a request option supplied to the client or passed as an additional argument to a call such as `client.Messages.New()`. The second is the `SetExtraFields` method, called on the params struct, meaning the value that holds a request's typed fields.

The second route suits this layout, since the helper can call `SetExtraFields` before it returns the params. It applies to the body. An undocumented query string parameter is sent with `option.WithQuery()` instead.